Care sheets for two hundred fish species have been drafted by Claude for an aquarium supply shop, and the bulk job has finished. Now the PHP developer faces a loop variable and three questions: which fish is this, did it work, and where is the response?

Each item yielded by `$client->messages->batches->resultsStream($batch->id)` in the Claude PHP SDK answers all three. Its `customID` identifies the request, using the ID supplied when the message batch was created. Its `result` holds the outcome in `result->type`. For a succeeded request, the response sits in `result->message`.

```php
foreach ($client->messages->batches->resultsStream($batch->id) as $entry) {
    $species = $entry->customID;
    if ($entry->result->type === 'succeeded') {
        $sheets[$species] = $entry->result->message;
    }
}
```

The other possible types are `'errored'`, `'canceled'` and `'expired'`, which is why the check comes before the message is read.